After a week of prospecting in Claude, a revenue operations analyst named Kwame has companies and people scattered across chats. He wants to group them into saved collections, one for companies and one for individuals, and keep adding to them.

The Sumble plugin from the Claude marketplace provides two parallel sets of list tools. For companies, there are ListOrganizationLists, GetOrganizationList, CreateOrganizationList and AddOrganizationsToList. For people, there are ListContactLists, GetContactList, CreateContactList and AddContactsToList. The two sets mirror each other, with a List, Get, Create and Add tool in each. They match what Sumble's listing promises: building and managing account and contact lists without leaving the conversation. Kwame would turn to the organization set for his target companies and the contact set for the individuals he plans to reach.